# Code review: an attach handler that resends every failed check

This Python function interprets a 400 error from the Admin API attach request for External Storage, the customer-owned bucket used with Enterprise Frontier Safeguards (beta). The request named the bucket in both `safeguards_storage` and `transcripts_storage`, and `body` is the parsed JSON response.

```python
def next_step(body):
    details = body["error"].get("details") or {}
    if details.get("failed_checks"):
        return "safeguards attached; fix message and resend"
    return "unknown"
```

**The state it reports is wrong.** When the bucket is refused in `transcripts_storage`, a failed check changes nothing. The `safeguards_storage` in that request isn't attached either.

**`transcripts_support` depends on the cloud.** With `storage_verification_failed` and a single object whose `check` is `transcripts_support`, a Google Cloud Storage user follows the `message` and resends. On Amazon S3 a second send won't help, and the `message` gives the reason.

**`already_registered` depends on the field.** For `transcripts_storage` it goes to the Anthropic account team. For `safeguards_storage` on Amazon S3 it takes the same fix as at activation. With fixed IAM role names, it can also mean that another organization has used the AWS account.

**More cases need a person.** An error saying that storage can't be attached for transcripts yet goes to the account team. `approval_required` concerns Anthropic's approval to turn off Anthropic Human Review, so it isn't a bucket fault.

A revision for refusals of `transcripts_storage`:

```python
def after_transcripts_refusal(body, bucket_type):
    details = body["error"].get("details") or {}
    checks = [c["check"] for c in details.get("failed_checks", [])]
    if "already_registered" in checks:
        return "nothing attached; contact account team"
    if checks == ["transcripts_support"] and bucket_type == "s3":
        return "nothing attached; read message, do not resend"
    if checks:
        return "nothing attached; fix message, then resend"
    return "nothing attached; read the error message"
```